A solar installer's quoting tool, written in Python, sends the Claude API a raw schema that still carries Pydantic's constraint names. One field goes through and the other breaks the request, which puzzles the developer.

```json
{
  "panel_price": { "type": "number", "decimal_places": 2 },
  "roof_area": { "$ref": "#/$defs/area", "gt": 0 }
}
```

Position explains it. In structured outputs (Claude's JSON shaped by your schema), the keywords `ge`, `gt`, `le`, `lt`, `multiple_of`, `max_digits`, `decimal_places` and `example` return a 400 error only on an object or next to `anyOf` or `$ref`. Here `gt` sits beside `$ref`, so it fails and must be removed. Anywhere else these keywords are accepted but not enforced, so `decimal_places` does nothing to `panel_price`, and the tool needs its own rounding check. Claude 5.5 and earlier models differ in some rules and limits.